When asked to assess his own photographs, Anselm falls back on general statements such as "street photography is always intimate." The remarks sound fine and tell him nothing about which of his pictures succeed.

An exercise called "Your Work Through the Lens" is built for this habit. It belongs to the Creative Value Lens lesson in Claude Academy's AI Fluency for Creative Work course. The learner chooses three real pieces of their own work and rates each on Expression (the experience it produces), Connection (the relationship it facilitates), and Distinctiveness (what makes it unlike any other work). Every rating needs a reason specific to that piece, not to the category the piece belongs to. Anselm would select three actual photographs and, for the one of a bus stop at dusk, explain each rating by pointing to what is in that frame.